**How do I get my gene expression CSV into Claude?**

There are two ways to upload genomic data files in a Claude chat. One is to click the (+) button in the chat bar and browse through your files. The other is to drag the files and drop them into the chat box area. Use CSV or TSV files containing differential expression results, normalized counts, or other quantitative genomics data. Once they're attached, describe what you want to explore, and Claude can use the files to run computational analysis and produce visualizations.